**Q: My understanding is that Claude Code's HIPAA settings example stops developers from pointing Claude Code at an LLM gateway or signing in to a different organization. Have I got that right?**

Yes. The example's `settings-hipaa.json`, deployed as `managed-settings.json`, includes `forceLoginMethod`, `forceLoginOrgUUID`, `allowedProviders` and `cleanupPeriodDays`. These are the four keys from the setup page "Set up Claude Code (local mode) for a HIPAA-ready organization."

With them in place, Claude Code (local mode) refuses cloud providers, LLM gateways, custom base URLs and sign-ins to other organizations. Replace the `forceLoginOrgUUID` placeholder with your organization ID before deploying, because until it matches, Claude Code exits at startup for every claude.ai sign-in.